**Why a newly added item is unreadable in an srt sandbox**

A file or folder that appears in a profile directory whose children were granted one by one does not become readable to sandboxed commands right away under Anthropic Sandbox Runtime (srt) on Windows (alpha). Read access arrives only when the grant is next refreshed, and that cannot happen while sessions are open. Making the item readable therefore means closing the running sessions and then refreshing srt's profile read grant.